**The Cisco/Polycom Rooms tag of the Zoom CRC API**

Cisco/Polycom Rooms is the tag, or endpoint group, that covers managed rooms in the Zoom Conference Room Connector (CRC) API. The Zoom plugin's `crc.md` reference gives it five operations. Two act on `/crc/managed_rooms` to list rooms and create one, and three address a single room by its device ID to get, update or delete it.

```
GET    /crc/managed_rooms              ListManagedRooms
POST   /crc/managed_rooms              CreateaManagedRoom
GET    /crc/managed_rooms/{deviceId}   GetaManagedRoom
PATCH  /crc/managed_rooms/{deviceId}   UpdateaManagedRoom
DELETE /crc/managed_rooms/{deviceId}   Deleteamanagedroom
```